While debugging a failed deployment, a DevOps assistant prints a configuration file. The file contains a database password, and the application passes the whole text straight into the conversation.

This assistant uses Claude's bash tool (`bash_20250124`). Claude requests a command in a `tool_use` block, the application runs it, and the output reaches Claude only when the application returns it in a `tool_result` block in the next request. That gives the developer a point at which to act: redact credentials and other secrets from the output before returning it to Claude. Here, the application removes the password from the text and then builds the `tool_result`.

Redaction is one of the controls to add beyond isolating the session in a container or virtual machine. A related precaution applies when the shell starts: unset `ANTHROPIC_API_KEY`, `ANTHROPIC_AUTH_TOKEN` and `ANTHROPIC_IDENTITY_TOKEN` so the commands Claude requests don't inherit them.